PSR-18 is the HTTP client standard that the Anthropic PHP SDK uses to send its requests to the Claude API. The SDK finds any installed PSR-18 client automatically, so the application does not have to name one. Among those clients, Guzzle is the recommended choice, because the SDK configures it for streaming responses with no additional setup from the developer.